`managedSourcesBehavior: "merge"` makes Claude Code (v2.1.242 or later) combine all the managed settings sources an organization delivers, and it comes with a warning. Entries from a lower-ranked source, such as `permissions.allow` rules, are added to the policy. For that reason, set `"merge"` only when developers can't create or edit an MDM policy or a managed settings file on their machines.

```json
{
  "managedSourcesBehavior": "merge"
}
```